Amazon Bedrock stops at Claude Sonnet 5.5 and Claude Sonnet 5 among the Sonnet models it lists for async tools, the Messages API way to leave a slow tool call open with `status: "running"`. One newer Sonnet model is missing there, though every other platform lists it: Claude Platform on AWS, Amazon Bedrock (bedrock-runtime, by InvokeModel and not Converse, outside AWS GovCloud), both hostings of Microsoft Foundry (Anthropic and Azure), both Claude Models on Google Cloud offerings, and the Claude API. That model is Claude Sonnet 5.6.